**Q: Which Zoom Video SDK Windows samples should I look at for recording or streaming a session?**

The Video SDK Windows samples reference in the Zoom plugin for Claude, kept under partner-built/zoom-plugin in the anthropics/knowledge-work-plugins repository, groups two samples under the heading "Recording & Streaming". The first is `VSDK_CloudRecording`, which covers Zoom cloud recording; the overview table in the same reference notes that it starts and stops a cloud recording. The second is `VSDK_RTMSDemo`, whose feature the reference gives as "Real-time messaging service", with RTMS integration as its key feature. Both belong to Zoom's official Windows sample applications, hosted at https://github.com/zoom/videosdk-windows-rawdata-sample.